# Questions from new users of the Claude Code extension for VS Code

**I installed the extension. Where do I type?**
Open a file first. The Claude icon, which looks like an orange starburst, sits at the top right of the editor, and clicking it opens the chat panel. At the bottom of that panel is the prompt box. Write your question there and send it with `Enter`.

**Is there a tour?**
Yes. Run **Claude Code: Open Walkthrough** from the Command Palette. The shortcut for the palette is `Ctrl+Shift+P` on Windows and Linux and `Cmd+Shift+P` on Mac.

**I have a Max plan. Which button do I click on the sign-in screen?**
Click **Claude.ai subscription**. The same button serves Pro, Max, Ultra, Team, and Enterprise plans. After the click, you complete the sign-in in your browser.

**I clicked the button and no browser appeared. What now?**
The chat panel shows a URL. Sign in at that address and you will be given an authorization code. Paste it into VS Code, then click **Continue**.

**A colleague who just installed the extension has a chat panel that looks different from mine. How do I get that design?**
First-time installs in desktop VS Code have a default design as of v2.1.339. When a panel doesn't match it, the fix is to turn on the setting named **New Look**.